**I'm writing a mod for Claude Code and want people to type a few lines of notes into it. Can `Input` be more than one line tall?**

Yes, in the terminal. Claude Code 2.1.301 (October 15, 2026) added `rows` to a mod's `Input`, which gives you a text field of several lines.

Tell your users how the keys behave, because Enter does not insert a line break in this field. Enter submits. To start a new line, they press Shift+Enter or type a backslash before pressing Enter. The multi-line field was announced for the terminal, and it requires 2.1.301 or later.